SMS Consent is a tag in the Zoom Phone API that contains a single operation, according to the Phone reference of the partner-built Zoom plugin in anthropics/knowledge-work-plugins. That operation, `getNumberConsentOptStatus`, is a `GET` request that takes a `{consentId}` in its path and lists the opt statuses of phone numbers assigned to an SMS consent.

```
GET /phone/sms_consent/{consentId}/phone_numbers/opt_status   getNumberConsentOptStatus
```